**An error event arrived, and then the agent replied anyway. Bug?**

*On our self-hosted Claude Managed Agents server, my log shows `session.error` followed by a normal answer in the same turn. Seems contradictory.*

That sequence is expected. The server can retry a failed model call and finish the turn, so a `session.error` event on the session's stream isn't a reason to stop reading. Print it and continue. With the Python SDK, guard against a missing error object when you read the text:

```python
for event in stream:
    match event.type:
        case "session.error":
            error_message = event.error.message if event.error else "unknown"
            print(f"\n[Error: {error_message}]")
```

Leave `break` out of that case. End the loop on `session.status_terminated`, or on `session.status_idle` when `stop_reason.type` isn't `requires_action`.